**Can Claude Code still launch the shortcuts I saved in the Chrome extension using its built-in browser tools?**

Not with the two tools that did that job. Claude Code 2.1.319 removed these from its built-in Claude in Chrome tools:

- `shortcuts_list`, which listed shortcuts saved in the extension
- `shortcuts_execute`, which started shortcuts saved in the extension

If you have a prompt or workflow that tells Claude Code to call either tool by name, it needs updating, because neither is part of the built-in Claude in Chrome set from 2.1.319. The removal names only those two tools.